The Slop Test, a reference file of the outreach-composer skill in Anthropic's small-business plugin, says every outreach message needs exactly one ask and that the ask should be small. Its good example is "Worth a 10-minute call Thursday?" According to the file, a vague ask gets a vague non-response, while a specific small ask gets a yes or a no, and both answers are useful.